A code-migration agent works through a large repository over many model calls. Its developer wants it to carry forward what it reasoned earlier, and he has started drafting a tool that makes the agent write its reasoning into notes.

A self-hosted Claude Managed Agents server can send a model's earlier thinking back with each call so that the model keeps its reasoning. The related setting is `inference.thinking_binding` (`CMA_INFERENCE__THINKING_BINDING`). It controls whether the server sends the `thinking.block_binding` field and the `thinking-binding-controls-2026-08-01` beta.

The setting applies to the `anthropic` and `bedrock` providers, and to `gateway` with `format: anthropic-messages`. Its default is `true`, except with `gateway`, where it is `false`. His server uses `bedrock`, so the setting is already on and needs no edit. Written out explicitly, it looks like this:

```yaml
inference:
  provider: bedrock
  thinking_binding: true
```